**How do I retire a service account through the Claude API?**

*We have an old deploy bot identity in our Anthropic organization that nobody uses anymore. Which endpoint gets rid of it?*

Use Archive Service Account, one of the Claude API's beta organization endpoints. It is a POST request:

```
POST /v1/organizations/service_accounts/{service_account_id}/archive
```

The single path parameter, `service_account_id`, is a string holding the ID of the service account you want to archive, for example `svac_01SDCCSbTxrXDpWc1phhtcfK`. Authenticate with an OAuth access token that has the `org:admin` scope, because Admin API keys are not accepted. Also check that no live (non-archived) federation rule still targets the account, since the call is rejected with HTTP 400 in that case.